An instructional designer compares two differentiated sets, one in Word and one as Design pages, and wonders whether the lesson data behind them dictates the layout.

In Anthropic's k12-lesson-differentiation skill, both start from `differentiation.json`, the baseline file for the teacher plan and three tier documents. The Word path renders it block by block. On other paths, Claude Docs and Design pages are made from it.

The file's block types are a content inventory, not a layout. A `workspace` means "room to write here", a `fill_table` means students fill in a grid, and a `fill_in` is a blank in a sentence. On the canvas, the skill tells Claude to render each block however serves the page. Jobs the renderer does by itself, such as sizing writing space and setting row heights, are Claude's to do there.